**Decision guide: matching a situation to a multi-agent coordination pattern**

Six situations are mapped to five patterns in the summary table of "Multi-agent coordination patterns: Five approaches and when to use them," which Anthropic published on April 10, 2026. They can be read as questions about the system being built.

1. *Is the output quality-critical, with explicit evaluation criteria?* Use Generator-Verifier, where one agent produces output and another accepts it or rejects it with feedback.
2. *Does the task decompose clearly into bounded subtasks?* Use Orchestrator-Subagent, where a coordinator dispatches short, focused work to other agents.
3. *Is the workload parallel, with independent, long-running subtasks?* Use Agent Teams, where workers keep their context across sustained, multi-step work.
4. *Is it an event-driven pipeline with a growing agent ecosystem?* Use Message Bus, where agents publish and subscribe and a router delivers the events.
5. *Is it collaborative research in which agents share discoveries?* Use Shared State, where agents read and write one persistent store.
6. *Is it a requirement to have no single point of failure?* Shared State is again the match, which makes it the only pattern listed twice.

The last two patterns can both handle complex coordination among many agents. To choose between them, Anthropic asks how the work moves: as discrete events, or by building up into a knowledge base that agents share.

The post also names a default. For most use cases it recommends beginning with orchestrator-subagent, on the grounds that this pattern covers the widest range of problems with the least coordination overhead. A team then watches where it struggles and moves toward other patterns as specific needs become clear.